**Will Claude Fable 5.2 actually delegate less if I tell it subagents are expensive? Any evidence?**

Yes, there's a measurement. Anthropic compared two subagent tool descriptions at `high` effort, and the longer one, focused on what a subagent costs, roughly halved the number of subagents that Claude Fable 5.2 started compared with the shorter version. So when the model delegates too much, say more in the description about what a subagent costs in your harness. That result came from Anthropic's tests at `high`, so test the change on your own tasks. Use fresh conversations for it, since resuming a stored conversation after changing `tools` can fail with a 400 error.